**Q: I'm new to tuning against evals. In several failing transcripts from my Claude-powered app, the model hunts around for a detail and then guesses. What kind of failure is that, and should I keep adding content?**

That pattern marks an "artifact gap." The artifact is whatever you are tuning, and the gap means the model never had the fact it needed. A transcript that shows guessing or searching is the tell. This is the failure type that the hill-climbing loop (analyze failures, apply a change, rerun the eval) is built to fix, so keep iterating on these cases. Check that the fact really is missing, though. If it already exists in the artifact and the model didn't reach it, the failure is structural and needs reorganizing.